**Overlapping tool execution with model output in commerce-agents**

The shopping agent in anthropics/commerce-agents, when run on the Messages API, does not wait for the model to finish a round before running the tools it has called. As soon as the content block for a tool call is closed, the call begins executing, and the model goes on writing the remainder of the round in the meantime. The `shopping_agent_runtime` package names this behavior `eager_tool_dispatch`.